**Reading one stored memory on Amazon Bedrock**

Suppose an application using the Claude API through Amazon Bedrock knows the ID of a memory store and the ID of one text document held in it, and wants that document back. It sends a GET request that places both IDs in the URL, store first and memory second:

```
GET /anthropic/v1/memory_stores/{memory_store_id}/memories/{memory_id}
```

The response holds that one memory. This beta endpoint is named Retrieve a Memory.